Reading a pull request for the Anthropic SDK for TypeScript, a senior engineer named Oleg sees code that trusts whatever the server sends back. His instinct is to comment that a quick check would be safer.

`REVIEW.md` in anthropics/anthropic-sdk-typescript tells him to hold that comment. Its "Don't report these" list includes a missing runtime check of an API response, a missing runtime type check of input the caller's types cover, and missing client-side validation. Reviewers are also told: "Don't suggest one as an idiom or for robustness."

Two exceptions remain. One is a value that decides a security or permission question. The other is reading into an error body that may not be an object, where that read would otherwise throw, though the fields it reads still pass through as-is. Oleg confirms that neither applies to this code and leaves the remark unwritten.